**Oldest sign-ups first, or latest activity first**

Mei builds an internal page for her consultancy with two views of Claude Academy activity: a timeline of course sign-ups from the earliest, and a feed of the most recent changes. She has been re-sorting the records in her own code.

The Claude API's List Academy Enrollments endpoint sorts them itself. `order_by` picks the timestamp, either `created_at` (the default) or `updated_at`. `order` picks the direction, either `desc` (the default, newest first) or `asc`. Her two views become:

```
GET /v1/organizations/academy/enrollments?order=asc
GET /v1/organizations/academy/enrollments?order_by=updated_at
```

With neither parameter, the newest `created_at` comes first. When enrollments share a timestamp, `id` decides their order.

Mei's consultancy can call the endpoint because it is a Claude Enterprise organization without HIPAA readiness enabled. Claude Platform (Claude Console) organizations cannot call it.